A market analyst's multi-agent research job, running through the TypeScript Agent SDK, was interrupted after most of its agents had finished. She doesn't want to repeat all the completed work from the beginning.

The `Workflow` tool (Agent SDK v0.3.149 and later), which runs a script that orchestrates many subagents, can resume a run. Its `resumeFromRunId` field takes the run ID of the prior `Workflow` invocation as a string. Completed `agent()` calls in the script whose inputs haven't changed usually return cached results, and the remaining calls run live.

```json
{
  "name": "market-research",
  "resumeFromRunId": "<run ID of the earlier invocation>"
}
```

Caching is usual but not guaranteed, so some completed calls may run again. Resuming also works in the same session only; a run ID from a different session can't be used, so she should resume in the session where the job started.